# From requirement to setting: a web fetch lookup table

Product requirements for Claude's web fetch tool usually map to a single optional field in the Messages API tool definition, or to a Claude Console setting.

| Requirement | Setting | Available in |
|---|---|---|
| Fetch from our sites only | `"allowed_domains": ["example.com", "docs.example.com"]` | Basic definition |
| Never touch one host | `"blocked_domains": ["private.example.com"]` | Basic definition |
| Ignore links found only in client-side tool results | `"url_sources": {"client_tool_results": {"type": "none"}}` | Basic definition |
| Cite the fetched content | `"citations": {"enabled": true}` | Basic definition |
| Cap content length in tokens | `"max_content_tokens": 100000` | Basic definition |
| Control whether cached content may be returned | `use_cache` | `web_fetch_20260309` or later |
| Control response inclusion in agentic workflows | `response_inclusion` | `web_fetch_20260318` or later |

"Basic definition" means `web_fetch_20250910`. The last two rows are not part of it, so needing either one forces a newer `type` value.

The first two rows are alternatives, because `blocked_domains` cannot be combined with `allowed_domains`. The figure 100000 is an example value. That limit is approximate, and it applies to text, not to binary content such as PDFs.

Requirements that begin with "across the whole organization" belong to an admin, who works on the Capabilities page of the Claude Console at https://platform.claude.com/settings/capabilities. The admin can disable web fetch there, after which any Messages API request including the tool is rejected with a 400 `invalid_request_error` stating that web fetch is not enabled. With the tool left on, the admin can define allowed or blocked domains on that page.

In Claude Managed Agents, web fetch is on by default in the agent toolset, and `citations` is not offered.